**Letting Claude improve its own skills from channel work**

As Claude works in an organization's channels through Claude Tag, it learns things that could make its skills (its instructions for specific tools and processes) better. Those lessons can be turned into pull requests that a human reviews, and a merged change then reaches all channels. Two things make this possible: the skills live in a git repository with auto-sync turned on, and Claude has write access to that repository. This arrangement is called a skills repository.